A chain of escape rooms gave each city its own account for calling Claude. When a group visits a second city, the hint bot reloads their old chat and continues it under the local venue's account. The bot is about to move from Claude Opus 4.7 to Claude Opus 5.6.

With several accounts in play, each Claude Opus 5.6 conversation has to remain in the account where it began, or in an account linked to that one. The developer should record the original account with every saved chat. Later turns then go through that account or a linked one, wherever the players happen to be.

This step applies to migrations from Claude Opus 5.5, 5, 4.8, 4.7, 4.6, 4.5, 4.1, or Claude Sonnet 5. It is not among the steps for Claude Sonnet 5.5 or Claude Sonnet 5.6, and it matters only to teams with more than one account.